**`limited` networking also bounds web search and web fetch**

`limited` networking in Claude Managed Agents (beta) applies the environment's `allowed_hosts` list to the web tools. A tool without its own list returns pages and results only from those hosts, and with no entries neither tool returns a page or search result. A host added for a web tool is also open to sandbox code. This Python example allows one host for `web_fetch`:

```python
environment = client.beta.environments.create(
    name="support-agent",
    config={
        "type": "cloud",
        "networking": {
            "type": "limited",
            "allowed_hosts": ["help.example.com"],
        },
    },
)
```

Set `allowed_domains` on the tool as well.